An operations engineer inherited a Model Context Protocol (MCP) server that still connects to clients over the older web transport. It works, so the upgrade ticket has sat in the backlog marked "no deadline known."

The older transport is HTTP+SSE, and SEP-2596, MCP's feature lifecycle policy (created 2026-04-17), gave it both a destination and a date. It classified HTTP+SSE as Deprecated, named Streamable HTTP as the migration target, and set the earliest removal at three months after the SEP reached Final.

The ticket should therefore read "move to Streamable HTTP." The three months are a grace period after which HTTP+SSE is eligible for removal. Nothing is removed automatically when it ends, because removal is a Core Maintainer decision made at release preparation. SEP-2596 is preserved as a historical record, so the current specification and its changelog show whether the transport is still present.